The corporate-legal cold-start interview skill in Anthropic's anthropics/claude-for-legal repository handles practices outside its standard categories, giving as examples international arbitration, public international law, amicus-only, academic consulting, pro bono panel, tribal court, military justice and maritime. It tells Claude to invite the user to describe the practice in their own words and to build the profile from that description. Claude is to flag which template fields were filled, adapted or left empty because they don't apply.